**`cma-sandboxes` chart and early Helm 4 versions**

The `cma-sandboxes` chart runs the dispatcher and the sandbox pods of self-hosted Claude Managed Agents in the `cma` namespace. On GKE 1.36.3-gke.1767000 or later it should not be managed with Helm 4.0.0, Helm 4.1.0 or any version between them. Those versions do install the chart, so the first deployment gives no sign of trouble. The risk comes afterward, when the chart can refuse an upgrade such as this one:

```bash
helm upgrade cma kubernetes/chart --namespace cma -f cma-values.yaml --wait
```